**Bash or purpose-built tools for a Claude API agent: what am I actually trading away with each?**

You are trading breadth against control. A bash tool gives Claude broad programmatic leverage, since a shell can perform almost any action. The cost lands on your harness, the code that handles Claude's tool calls: it gets an opaque command string, and that string has the same shape whether the action is a search or a push. A dedicated tool covers one action, but it hands the harness a hook specific to that action, with typed arguments. A common path is to begin with bash and promote individual actions once you need to gate, render, audit or parallelize them.